An SRE plans a long soak test against a billing MCP server through mcpdo. He fears the command will be cut off partway, and he is unsure whether his scenario file has to be copied to wherever the background daemon looks for files.

Neither is a problem. An `mcpdo tools/call --load` run happens inside the daemon, on the connection's live client, with that connection's transport, headers and OAuth tokens. The `mcpdo` process makes one round trip for the whole run, so a long `--load-duration` or a long staircase of stages isn't cut off. The connection's request timeout does still apply to each individual call.

Files are read by `mcpdo` itself and not by the daemon. Paths given to `--load-scenario`, `--load-args-file` and `--load-baseline` are relative to his working directory, and the parsed contents travel to the daemon with the run.